**One field every request needs**

Darnell wrote a Model Context Protocol (MCP) server for a travel agency. It asks users questions through the client, and now it must also send them to a sign-in page. His existing requests never say which kind of interaction they are.

Those requests are elicitations, sent with `elicitation/create`. As a breaking change, MCP proposal SEP-1036 (created 2025-07-22, status Final) requires all of them to include a `mode` parameter, either `"form"` or `"url"`. Darnell adds `"mode": "form"` to his in-client questions and uses `"url"` for browser interactions:

```json
{
  "jsonrpc": "2.0",
  "id": 3,
  "method": "elicitation/create",
  "params": {
    "mode": "url",
    "elicitationId": "550e8400-e29b-41d4-a716-446655440000",
    "url": "https://oauth.example.com/authorize?client_id=abc123",
    "message": "Please authorize access to continue."
  }
}
```

The proposal omits protocol changes made after finalization; the current MCP specification has the authoritative requirements.